**Beta types on the way in and on the way out**

*Question:* I'm adding the tool runner to a Go app that already has a helper matching `TextBlock` in Claude's replies. I assume I can reuse it unchanged?

*Answer:* Not as it stands. The Anthropic Go SDK's tool runner is a beta feature, and it uses Beta-namespace types throughout. Input messages are a `[]anthropic.BetaMessageParam`, and text in the output has to be matched as `anthropic.BetaTextBlock` rather than `TextBlock`.

```go
// input
messages := []anthropic.BetaMessageParam{
    anthropic.NewBetaUserMessage(anthropic.NewBetaTextBlock("What's the weather in Paris?")),
}

// output
for _, block := range message.Content {
    switch block := block.AsAny().(type) {
    case anthropic.BetaTextBlock:
        fmt.Println(block.Text)
    }
}
```

`messages` goes in the `Messages` field of `anthropic.BetaMessageNewParams`, and `message` is the `*BetaMessage` that `runner.RunToCompletion` returns.